Opening the same file twice in Claude Code, with no edits in between, gives back the file's content on the repeat read as of version 2.1.317. Earlier releases could answer such a read with a stub saying "file unchanged since your last Read". That stub belonged to the Read tool, and 2.1.317 took it out.